Ivan asked Claude Code to move his task onto a separate copy of the repository, and Claude answered that it had no tool for doing so.

The separate copy he wants is a git worktree, a working directory with its own files and branch. Claude enters and leaves worktrees with the `EnterWorktree` and `ExitWorktree` tools. When those are missing, the setting to check is `permissions.blockWritesOutsideWorkingDirectories`. Once that key is on, Claude Code either removes both tools or refuses calls to them.

Ivan doesn't have to change the setting to keep working. For an interactive session, he can start Claude Code in a worktree from the outset, which works while the key is on:

```bash
claude --worktree
```